**I'm about to spin up a workspace with Enterprise Frontier Safeguards for a customer. I figure we can switch off any side effects later. Anything I can't undo?**

At least one side effect stays. On Claude Platform, creating a workspace with Enterprise Frontier Safeguards (EFS) turns on Access Transparency for that workspace, and it turns on permanently, so there is no switching it off afterward.

Access Transparency is one of the changes EFS brings, so review the full list of what EFS changes before creating the workspace. EFS also has a rule against protected health information, which you should read at the same point, ahead of creation.